**We build on Claude Platform and have a Console org. I assumed we could manage plugin installation settings through the API like anyone else. Correct?**

No. The Plugins API is offered to Claude Enterprise organizations only, and that includes Set Plugin Installation Setting (`POST /v1/organizations/plugins/{plugin_id}/installation_settings/{target}`), the endpoint that sets an organization-owned Plugin's installation setting for the organization or for one RBAC Group. Claude Platform organizations, also called Claude Console organizations, cannot use it. There is a second exclusion as well: organizations with HIPAA readiness enabled do not have access to the Plugins API, so being on Claude Enterprise is necessary but is not always enough.